**Q: Can Claude help clean up old Cloud Storage HMAC keys through Claude Tag? Listing them over the XML API just failed.**

Yes, if Claude switches to the JSON API. On a Google Cloud identity in Claude Tag's federated agent access, **Block requests that mint new credentials** is on by default. It refuses Cloud Storage requests with a query parameter whose name contains `action`, which includes XML API requests for HMAC keys. To list, update, or delete HMAC keys, use the JSON API.

Two kinds of JSON API request stay refused while the block is on: requests that create HMAC keys, and requests that use `POST`, `PUT`, or `PATCH` on IAM or ACL settings. This is current behavior and may change.